The `workspace_ids` filter of `anthropic_telemetry_destinations`, a data source in the Anthropic Terraform provider, matches destinations that cover a listed workspace. A destination covers a workspace in three cases: its `workspaces.type` is `all`, its `include` list has the workspace, or its `exclude` list doesn't have it. Destinations in either state, enabled or disabled, can match. An ID that isn't the ID of one of the organization's workspaces matches no destination, not even one whose type is `all`.